**Tuning old prompts without losing control**

The prompts in a dog-training advice app were written for an earlier Claude model. The developer wants them adjusted for Claude Opus 5.6 but fears a rewrite that changes behavior he likes.

The `/claude-api` command accepts plain-language instructions, including limits on what may be changed:

```text
/claude-api update this project's prompts for claude-opus-5-6. Only fix behavior that I confirm.
```

Before touching anything, he can ask for a read-only report and then run the migration:

```text
/claude-api list what breaks moving to claude-opus-5-6. Don't edit code.
```

```text
/claude-api migrate this project to claude-opus-5-6
```

The sentences after the model ID carry the constraint: one restricts fixes to behavior he confirms, and the other forbids code edits. For his next idea, a puppy-name generator with no code yet, the same command starts from nothing:

```text
/claude-api build a small app that uses claude-opus-5-6
```